**Eight rounds of eval budget: how should I spend them?**

*My plan was to stay on the system prompt of our Claude agent and polish one sentence per round.*

That plan risks rounds whose effect you can't see. The example approach for `/claude-api hillclimb` spends rounds only on changes big enough to show above the eval's noise floor, the variation in score that appears without any real change. A rewritten section or a new rule qualifies, and a reworded line does not. The same approach also avoids settling on one lever at the start: early rounds try different ones, such as tool descriptions, the system prompt and `effort`, to find where the headroom is.